**Exam question with model answer: reading a legacy thinking request**

*Study this Claude API call, written with the Anthropic Python SDK, and explain (a) the `betas` argument, (b) which models it suits, (c) whether `budget_tokens` could be 20000, and (d) what the loop prints.*

```python
import anthropic

client = anthropic.Anthropic()

calculator_tool = {
    "name": "calculator",
    "description": "Perform arithmetic calculations.",
    "input_schema": {
        "type": "object",
        "properties": {"expression": {"type": "string", "description": "The math expression to evaluate."}},
        "required": ["expression"],
    },
}
database_tool = {
    "name": "database_query",
    "description": "Query the product database.",
    "input_schema": {
        "type": "object",
        "properties": {"query": {"type": "string", "description": "The database query."}},
        "required": ["query"],
    },
}

response = client.beta.messages.create(
    model="claude-sonnet-4-6",
    max_tokens=16000,
    thinking={"type": "enabled", "budget_tokens": 10000},
    tools=[calculator_tool, database_tool],
    messages=[{"role": "user", "content": "What would 80 units of product B earn?"}],
    betas=["interleaved-thinking-2025-05-14"],
)

for block in response.content:
    match block.type:
        case "thinking":
            print(f"Thinking: {block.thinking}")
        case "tool_use":
            print(f"Tool call: {block.name}({block.input})")
        case "text":
            print(f"Response: {block.text}")
```

**(a)** The `enabled` type selects manual extended thinking, the legacy mode with a token budget. The `betas` list sends the beta header that adds interleaved thinking, meaning thinking between tool calls. It goes through `client.beta.messages.create`. The `ant` CLI equivalent is `ant beta:messages create --beta interleaved-thinking-2025-05-14`, with the body supplied as YAML in a `<<'YAML'` heredoc.

**(b)** The header works on Claude Haiku 4.5, Claude Opus 4.5 (deprecated on Anthropic-operated platforms), Claude Sonnet 4.5 (retired, except on Amazon Bedrock `bedrock-runtime`) and Claude Sonnet 4.6. On Claude Sonnet 4.6, the model used here, it functions but is deprecated.

**(c)** Yes. Without interleaving, `budget_tokens` must be less than `max_tokens`, which is 16000 here. With interleaving, the budget is shared by every thinking block in the assistant turn, which is the entire tool-use loop, so 20000 is allowed.

**(d)** The loop branches on each block's type. It prints `block.thinking` for thinking, `block.name` with `block.input` for a tool call, and `block.text` for text.